**Operator's runbook: tuning Anthropic SDK tracing with environment variables**

Operators can adjust some OpenTelemetry behavior of the Anthropic SDK without touching application code. The SDK's tracing options control what a span contains and where it is sent. Each can be set in code, and four also read an environment variable:

- `ANTHROPIC_OPEN_TELEMETRY_TRACES_CONTENT_MODE` for the content mode.
- `ANTHROPIC_OPEN_TELEMETRY_TRACES_MAX_CONTENT_BYTES` for the per-span content limit, which is 0.75 MB by default and corresponds to `traces.max_content_bytes` in Python.
- `ANTHROPIC_OPEN_TELEMETRY_PROPAGATION` for trace headers.
- `ANTHROPIC_OPEN_TELEMETRY` for the on/off switch.

The `conversation_id` and `tracer_provider` options have no variable listed, so developers set them in code.

**When the HTTP client already sends trace headers.** Set `ANTHROPIC_OPEN_TELEMETRY_PROPAGATION=false`. The SDK then leaves trace context and baggage headers off its requests and goes on emitting spans. Propagation is on by default, and the option exists in every SDK except C#.

**Before relying on any variable, read the client constructor.** A client that receives `open_telemetry` in code (`openTelemetry` in TypeScript, Java and PHP, `OpenTelemetry` in C#, `option.With…()` in Go, `.open_telemetry()` in Rust) overrides that option's variables as a whole, nested keys included. Settings from code and from the environment are not blended. A nested key missing from the code falls back to its default even when its variable is present. For example, a Python client whose `open_telemetry` dictionary omits `max_content_bytes` keeps the 0.75 MB limit regardless of what the deployment exports.